The `config` object of a Zoom AI Services Scribe batch job is a required top-level field of `POST /aiservices/scribe/jobs`. The Zoom plugin's Scribe API reference in Anthropic's knowledge-work-plugins repository lists seven subfields for it:

```
language
word_time_offsets
channel_separation
diarization
profanity_filter
output_format
segmentation_mode
```

It travels in the same request as the two other required fields, `input` and `output`.